**Missing the start of an agent's reply in Rust**

If the first events of a Claude Managed Agents run (beta) never show up, check the order of two calls. Events that occurred before a stream was opened are not delivered on it, so sending the message first can lose whatever happens in between. The fix is to await `events.stream(&session.id)` first, send second, and read with `try_next()`.

```rust
use anthropic::types::beta::sessions::events::{BetaManagedAgentsEventParams as UserEvent, EventSendParams};

let events = client.beta().sessions().events();
let mut stream = events.stream(&session.id).await?;
let message = UserEvent::user_message("Rename the config loader");
events.send(EventSendParams::builder().session_id(&session.id).events([message]).build()).await?;
while let Some(event) = stream.try_next().await? {
    match event {
        // arms for the events you handle
        _ => {}
    }
}
```